Requests to the server or model calls from it can fail after an upgrade of self-hosted Claude Managed Agents when something sits between the server and the systems it talks to. Two conditions decide whether the extra network checks apply: the release being replaced is 0.16.0 or earlier, and inbound or outbound server traffic passes through an intermediary. The intermediaries that count are proxies, firewalls, and model gateways. Any one of the three is enough to make the checks part of your upgrade.